**How do I pull the latest content of a Code Artifact through the Claude Compliance API?**

Call the "Download Code Artifact Content" endpoint, one of the Claude Compliance API's Apps endpoints, with the Artifact's ID in the path:

```
GET /v1/compliance/apps/code/artifacts/{artifact_id}/content
```

The response body is the Artifact's current content. It arrives as a stream, sent in chunks, and it carries no `Content-Length`, so the response does not declare its total size up front. The path takes only `artifact_id` and names no version. To fetch one specific version, use the separate endpoint `GET /v1/compliance/apps/code/artifacts/{artifact_id}/versions/{version_id}`.